**Header name case in SEP-2243**

Header names such as `Mcp-Method` are case-insensitive under SEP-2243, the Model Context Protocol (MCP) proposal created on 2026-02-04 for the Streamable HTTP transport. The rule follows RFC 9110, which calls header names "field names". MCP clients and servers alike MUST compare header names case-insensitively, so both lines below name the same header:

```http
Mcp-Method: tools/call
mcp-method: tools/call
```